It is release day, and Amara, who manages releases for a mobile banking team's web app, has been told that a test run did not pass. She wants to go from the run as a whole down to the individual result and then to what it left behind.

Her team tests with Checkly, and Checkly MCP, Checkly's official MCP server listed in the Claude marketplace, has five tools for test sessions:

```
get-test-session
list-test-session-results
get-test-session-result
list-test-session-result-assets
fetch-test-session-result-asset
```

Read in that order, the names follow Amara's path. `get-test-session` gets the session, `list-test-session-results` lists its results, and `get-test-session-result` gets one of them. The remaining two concern result assets: `list-test-session-result-assets` lists them and `fetch-test-session-result-asset` fetches one. The listing names test sessions among the things to use the server for.